**Tidying the spelling of an integration's name**

An IT lead dislikes that one of the agency's connectors appears as `records search` and wants it to read `Records Search`. It looks like a purely cosmetic edit.

Claude for Government release 2026.11.06.1 changed the Admin Console to accept capital letters in connector names, so the new spelling is allowed. The edit has a side effect, though. Changing only a connector's capitals can reset members' tool choices for that connector and ask them to connect again. The IT lead should tell members beforehand and pick a time when reconnecting is convenient.

Scripts that read connector events from the Compliance API can see the capitalized spelling too. Those events include a `display_name` field holding the typed name when that name has capitals.